A support engineer receives a message from a colleague that says only that meetings in their Android app have stopped working. He needs to decide what to ask for before anyone starts changing code.

The app uses the Zoom Meeting SDK, and the Zoom plugin for Claude has advice for this moment. Its Android reference, `skills/meeting-sdk/references/android.md` in Anthropic's knowledge-work-plugins repository, says to collect logs and the specific error code. The reason it gives is that many issues are version or parameter mismatches.

He writes back asking for two things: the logs from the failed attempt and the exact error code. With those in hand, he looks first for a mismatched version or parameter. For version drift checks, the reference points to `../android/references/android-reference-map.md`.